A hosted-service sandbox image, meaning one that your workers used with Anthropic's hosted Managed Agents service, has to pass the custom-image requirements before a self-hosted Claude Managed Agents server can rely on it. Verify three groups. The packages are Git 2.38 or later, `curl`, `jq`, and ripgrep, plus an `nc` with `-z`, `-w`, and IPv6 support on Kubernetes. The shell settings are `histchars`, `HISTFILE`, `INPUTRC`, and `TERMINFO`. The scripts, both from the server's release archive, are `cma-with-repositories`, which clones one session's repositories, and `cma-with-egress`, which points tools at the egress gateway if the server runs one.